A voice kiosk in a science museum shows a spinner until the first words of Claude's reply arrive. For most visitors the wait is short, but on a few questions it stretches noticeably, and those replies turn out to come from a different model than the one requested.

The longer pause is a property of server-side fallback, the beta on the Claude Messages API that reruns a refused request on another model inside one API call. When the first model refuses before producing any output, the time to first byte includes that declined attempt. The kiosk's spinner and wait thresholds should allow for it.

Follow-up questions may not pay the same delay. For about 1 hour, later requests in that conversation can go straight to the fallback model. This is called sticky routing, and it skips an attempt that is likely to be declined.